**Q: Can I start a Claude conversation at one effort level and switch partway through?**

Yes, and the Claude Messages API gives you two routes. Effort is the setting that controls how many tokens Claude spends on a response.

1. **Per-message effort change.** On models that support it, a `system` message inside `messages` sets the new level. The prompt cache survives this change.
2. **New top-level value.** Send a different `output_config.effort` on the next request. Doing so can invalidate the prompt cache, either partly or completely.

The practical difference is caching. When your conversation depends on cached earlier turns and your model offers per-message effort, choose the first route.